The Console's Capabilities page (`https://platform.claude.com/settings/capabilities`) lets an organization admin turn web search or web fetch off, and the choice carries into Claude Managed Agents sessions. Once a tool is off, each call the agent makes to it, whether `web_search` or `web_fetch`, returns an error result to the agent. The session itself is not ended by this; it continues.